A real estate software company has two Anthropic organizations, one for experiments and one for production. A developer applying to offer customer-controlled storage for Claude on Amazon Bedrock is tempted to sign in with whichever is handy and switch later.

That shortcut is risky in the Enterprise Frontier Safeguards (EFS) platform application. The application link opens Anthropic's Verification Portal, and once an AWS account is linked to an Anthropic organization there, the applicant cannot unlink it on their own.

The right organization is the one that will hold the company's user profiles, which identify each end customer (a customer of the platform) to Anthropic. In the portal, the developer does the following:

1. Signs in to the organization that will hold the user profiles.
2. Links the AWS account and applies to be a platform.
3. Accepts the EFS terms for customer use.

Anthropic then reviews the application.